**Q: Claude Code Remote Control says something "wasn’t run on your computer". What do I do?**

Read the rest of that message, because it names the fix. In a Claude Code Remote Control session, a notice containing `wasn’t run on your computer` or the plural form `weren’t run on your computer` comes with its own instruction, and the recovery step is to follow it. Don't stop at the phrase itself: look at the full text that surrounds it in the session and carry out what it says.